**Summarizing at the end of each task, in an app that uses threads**

A research assistant wants Claude to condense its history whenever a task wraps up, at a point chosen by its own code. That behavior is on-demand compaction (beta `compact-2026-09-04`, select models), and it is ruled out if the conversation lives in a thread. On the Claude API, Claude Platform on AWS and Claude in Microsoft Foundry, the thread can take one form of threshold compaction, which is tied to a token threshold instead of the application's timing. On-demand compaction is simply not available with message threads.